# Worked Example: Reading a Failed Run and a Refused Start

An agent in a Claude Managed Agents multiagent session (beta) uses dynamic workflows to process many documents. Each workflow run is reported through events on the primary thread's stream. Two sequences show how failures look.

**Sequence A: a run that outlives its lifetime**

```text
workflow_run.created
workflow_run.status_running
workflow_run.phase_started
workflow_run.error
workflow_run.status_ended
```

At `workflow_run.phase_started`, the client has `workflow_run_id` and `workflow_run_phase_id` but no name. It searches the `phases` list from the created event for a matching `id`, which today always exists, and would display the id if the search failed.

Next, `workflow_run.error` arrives with the run's id and an `error` object holding `type` and `message`. Here `error.type` is `timeout_error`, meaning the run's lifetime passed. The client keeps the run on its list, because a run that ends in error sends this event before its ending. `workflow_run.status_ended` then arrives with `result.type` set to `"error"`, and `result.error` repeats the same `type` and `message`. Only now is the run finished.

**Sequence B: one run too many**

Ten runs are open and the limit of open runs is at its default of 10. The agent tries to start another.

```text
workflow_run.error
```

This time `workflow_run_id` is `null`, since the server refused the start and created no run. The `error.type` is `max_workflow_runs_error`. That type belongs to `workflow_run.error` alone, so a client that inspects only `result.error` on ended events would never learn about the refusal.